**How to make requests with the MLflow Skills plugin**

MLflow Skills is a plugin that brings MLflow's open-source observability and evaluation platform into Claude Code, where it is used to instrument, trace, evaluate and improve AI agents. It is operated through ordinary prompts.

**1. Check the version.** The plugin requires MLflow 3.8+.

**2. Describe the task in natural language.** One of the plugin's skills is a dispatcher, which automatically passes an MLflow request to the specialist skill suited to it. You say what you want done, and the plugin handles the routing.

**3. Start from the suggested prompts.** The plugin's Claude marketplace listing offers these examples:

- "set up MLflow for my project"
- "instrument my agent with MLflow tracing"
- "evaluate my agent's response quality"
- "analyze this trace — why did it fail?"
- "fix this agent issue"

Instrumenting means adding tracing to the agent's code, and a trace is the record of a run that tracing produces.

**4. Look things up when you need information.** Two further prompts retrieve information. To query the official MLflow documentation, write "search MLflow docs for [topic]", replacing the bracketed word with the subject you want. To fetch aggregated performance data, write "query my MLflow metrics".